The week after a regional expo, a sales manager at a small catering company has four things on her mind. Which of the new contacts deserve a call? Did the code on the tasting table bring results? Is usage picking up? Has part of the arrangement stopped working?

Each of these matches a question that the Mojo — Pocket Capture connector for Claude is listed as handling. Pocket Capture collects leads in the field through QR codes, links and forms. With the connector, she can ask in plain language who to follow up with, how a capture point is converting, whether adoption is growing, and whether anything in her setup is broken or going to waste. She connects it from its Claude marketplace page and asks about her own capture operation. Its tool list includes `who_to_follow_up`, `capture_point_stats` and `setup_health`.